The Clinical Trials connector lets Claude search ClinicalTrials.gov. Claude can read each trial's full eligibility criteria there, which supports requests such as comparing a team's criteria with those of similar trials and citing each trial's NCT number. For drafting a clinical trial protocol with Claude, the connector is required context and is added together with the sample Clinical Trial Protocol skill.